**One assistant, three priorities**

Priya is planning her startup's first AI feature. Her notes list three wishes that pull against each other: the smartest possible answers, instant replies and a small monthly bill. She assumed there was a single Claude model and wonders which wish she must give up.

Claude comes in three model families, Opus, Sonnet and Haiku, and each is optimized for different priorities. The key difference between them is how they balance intelligence, speed and cost. Claude Opus delivers the highest intelligence, with moderate latency and higher cost. Claude Haiku is the fastest and favors speed and cost efficiency over maximum intelligence. Claude Sonnet offers a balance of all three.

Priya's next step is to rank her wishes for this feature. If intelligence comes first she picks Opus, if speed comes first she picks Haiku, and if she needs balance she picks Sonnet.